**Should agent notes record only mistakes?**

*I'm setting up a place for Claude Fable 5 to jot things down between runs. I figured it should list errors to avoid and nothing else.*

Save the successes as well. The suggested format covers corrections and confirmed approaches alike, each with the reason it mattered. Claude Fable 5 performs particularly well when it can write down lessons from earlier runs and refer to them later, and the storage can be as plain as a Markdown file. For layout, give every lesson its own file and put a single summary line first. This instruction covers it:

```text
Store one lesson per file with a one-line summary at the top. Record corrections and confirmed approaches alike, including why they mattered.
```